An administrator who wants a key for managing members or workspaces in a Claude Console organization should go to `platform.claude.com/keys/admin-keys`. That address is the Admin keys page, where Console Admin API keys are made. The page titled **API keys** serves another purpose: it shows the keys used for calling Claude. Those are Developer API keys, although the Claude Console drops the word "Developer" and names each one an "API key".